**Change plan: a subagent's MCP server gets a new address**

Consider a lead agent in Claude Managed Agents (beta) that delegates to a subagent listed in `subagents.predefined_agents`. The subagent's MCP server is moving to a new subdomain. The move touches four things.

**1. The subagent's definition.** The `url` changes, while the `name` in `mcp_servers` must still match the `mcp_server_name` of the `mcp_toolset` entry. The Python values, with a placeholder address:

```python
mcp_servers=[
    {"type": "url", "name": "tickets", "url": "https://mcp2.example.com/mcp/"},
],
tools=[{"type": "mcp_toolset", "mcp_server_name": "tickets"}],
```

**2. The lead's list.** The lead's configuration was snapshotted when it was created or updated, and the subagent is pinned to the version resolved then. Editing the subagent doesn't move that pin, and neither does a lead update that leaves the list out. Update the lead so that its list references the version with the new address. If that is version 2, the entry reads:

```json
{ "type": "agent", "id": "agent_01Lm4cV8yQ2tNs7XbKdR5h", "version": 2 }
```

**3. The vault credential.** A vault holds the credentials that a session uses for MCP servers. The credential's `mcp_server_url` has to refer to the same server as the agent's `mcp_servers[].url`. A changed subdomain breaks the match, as would a different path or a non-default port, and the MCP calls then fail to authenticate. Normalization lowercases the scheme and host and strips default ports and trailing slashes, so those differences are harmless.

**4. The environment.** If it is `limited`, add the new host to `allowed_hosts`. Otherwise session creation fails with a 400 error, even though a listed agent declares the server and the lead doesn't. Servers declared by agents in `workflows.predefined_agents` are checked too. Setting `allow_mcp_servers` to `true` in the environment's networking switches the check off.